# Decision guide: which Compliance API setting answers an approval question?

Several effective organization settings from the Compliance API (`GET /v1/compliance/organizations/{organization_id}/settings`) concern how much Claude can do without a person approving it. Choose the setting by the question you are asking.

**Can Claude skip approvals in Cowork?** Read `cowork_act_without_asking_mode_enabled`, the admin setting "Allow 'Skip all approvals' mode". It shows whether members can let Claude act without asking for approval. In unified Chat and Cowork, it applies to scheduled tasks and the built-in browser.

**Can Claude approve itself after a check?** Read `cowork_auto_mode_enabled`, the admin setting "Allow Auto mode". In this mode Claude approves its own actions after a safety check. The setting covers both Cowork and unified Chat and Cowork.

**Can members give a connector tool standing permission?** Two settings apply. `connector_tools_default_always_allow` shows whether members can choose "Always allow" for a connector tool, and some organizations have no admin switch for it. `cowork_mcp_always_allow_enabled`, the admin setting "Allow 'Always allow' for connector tools", covers connector tools that can make changes, in Cowork, cloud sessions and unified Chat and Cowork. Neither value proves that every tool call is approved. With the first one false, connector tools can still run without approval in some places, such as scheduled tasks. With the second one false, scheduled tasks can still run tools that make changes without approval.

**Can Claude reach a member's computer?** Read `computer_access_enabled`, the admin setting "Computer access". It shows whether members can let Claude access their computer's files, apps and browser from scheduled tasks, Claude on the web or the Claude mobile apps. Claude Code Remote Control has a separate setting, `claude_code_remote_control_enabled`.